The choice between design options stays with the engineer, who reviews the draft memo, signs it and defends it at the design review. No plant is committed to a design by the draft, and no system of record receives any write-back. That is the approval gate of `trade-study-report` in Claude for Manufacturing, which recommends without deciding, much as the plugin's `customer-inquiry-intake` recommends a bid and `root-cause-capa` ranks candidate causes without concluding.